A principal engineer at a retailer finds that any given change is described partly in four repositories, partly in the issue tracker and partly in design documents. She wants Claude to find what it needs across all of them.

Anthropic's December 17, 2026 article "The path to an AI-native SDLC: where and how to start" advises connecting Claude to the systems a change uses before adjusting review. It gives three steps:

1. Take one real change and list each place that has information about it, such as repos, the tracker and design documents.
2. Let Claude query each place under your current access rules.
3. Test Claude with questions your senior engineers can answer. If an answer is wrong, fix the tool or remove the old document.

Her senior colleagues can supply the test questions, since they already know the correct answers.